**Slicing Claude Code usage metrics by team or repo**

Breaking Claude Code usage metrics down by a custom dimension, such as which team or which repo the usage belongs to, relies on labels attached to the metric datapoints. Since release 2.1.161 (June 2, 2026), Claude Code has supplied such labels from the values set in `OTEL_RESOURCE_ATTRIBUTES`.